Priya, a backend engineer at a legal-training company, has been asked to get recorded lectures transcribed through Zoom's transcription API, and her first question is how her server proves who it is.

The Scribe skill in the partner-built Zoom plugin (in the anthropics/knowledge-work-plugins repository) answers this. The Zoom Scribe API authenticates with a Build-platform JWT bearer token, which is a signed JSON Web Token that her server generates. The skill documents three properties for it. The signing algorithm is `HS256`. The issuer claim holds the Build-platform credential identifier used by the Scribe API. The expiration should be kept to one hour or less.

So Priya signs a token with `HS256`, puts her Build-platform credential identifier in the issuer claim, sets an expiry no more than an hour out, and presents the result as the bearer token on Scribe requests.